Freeing engineers for higher-level architecture work is the stated goal when Anthropic's data engineering team gives much of its reactive work to Claude. By Anthropic's account, that architecture is what prevents pipeline breaks, data staleness and similar fire drills from happening in the first place. The rationale appears in the description of "Claude Code for Data Engineering", an on-demand webinar on claude.com.